**`container` is required while a programmatic call is pending**

The `container` request parameter identifies the code execution container to reuse on the Claude API. In programmatic tool calling, where Claude's code pauses to wait for your tool's result, the parameter is mandatory on the request that continues the paused call. The API rejects that request without it. In this Python SDK continuation, `messages` holds the history plus your `tool_result`, and `tools` is the original tools array:

```python
response = client.messages.create(
    model="claude-opus-5-6",
    max_tokens=4096,
    container="container_xyz789",
    messages=messages,
    tools=tools,
)
```